**Glossary for Anthropic's Knowledge Work Plugins, Illustrated with the Data Plugin**

These terms describe how plugins in the GitHub repository anthropics/knowledge-work-plugins operate.

**Data plugin.** The plugin for querying, visualizing and interpreting datasets. It writes SQL, runs statistical analysis, builds dashboards and validates work before it is shared.

**Skill.** An encoding of domain expertise, best practices and step-by-step workflows. The user does not invoke a skill; Claude draws on it automatically when it is relevant.

**Command.** An explicit action that the user triggers, written with a leading slash. The data plugin provides `/data:write-query`. Examples from other plugins are `/sales:call-prep`, `/finance:reconciliation` and `/product-management:write-spec`. What separates a command from a skill is who starts it: the user starts a command, and relevance brings in a skill.

**Connector.** The component that wires Claude to an external tool a role depends on. CRMs, project trackers, data warehouses and design tools are among the kinds of tool covered. The data plugin has seven connectors: Snowflake, Databricks, BigQuery, Definite, Hex, Amplitude and Jira.

**MCP server.** The means by which a connector reaches its external tool. A plugin keeps its tool connections in the file `.mcp.json`.

**Activation.** What happens once a plugin is installed. It is automatic: skills fire when relevant, and the plugin's slash commands are available in the session.